**Our knowledge base mixes prose articles, PDF manuals and bulleted checklists. Before I design ingestion, which input shapes does the Claude API citations feature accept, and how do they reach the API?**

Citations, the feature where Claude points to the passages behind its claims, work with three document types: plain text, PDF and custom content. Your articles map to plain text, manuals with text content map to PDF, and checklists suit custom content, where you supply your own list of content blocks.

For delivery there are two routes. A document can travel directly in the message as base64, text or a URL, or you can upload it through the Files API and reference it by `file_id`. Either way it appears as a `document` content block in a Messages API request with `"citations": {"enabled": true}`.